**I chose Keep on Claude Code's "Autocompact now defaults to 400k tokens" prompt. So I'm on 1M for good, including new models, right?**

Not for new models. That prompt concerns the auto-compact window, the point where Claude Code compacts the conversation, on your native 1M models. **Keep** does two things: the sizes you already saved stay, and models in your `/model` picker that were on the default `auto` setting get 1M saved. A model version released later isn't covered, so when you switch to it you have no saved size for it. After switching, run `/autocompact` with no value to see the window, since Anthropic can set a different `auto` window for future models. Run `/autocompact 1M` if you want the full window on that version.